**What did Rising Academies actually build with Claude?**

Two mobile-based educational tools. Rising Academies, an education organization working with communities across Sub-Saharan Africa, used Claude on the Claude Platform to develop Rori and Tari. Rori is a virtual math tutor aimed at students. Tari, which was newly launched when Anthropic published its case study on the organization, is a support system for teachers. According to that case study, the two tools complement existing educational systems: they add learning resources delivered through widely used mobile platforms, alongside the schooling that students and teachers already have.